**Q: My agent loops over the stream helper's final message and executes every `tool_use` block it finds. Occasionally one has missing arguments. What check am I lacking?**

Finding a `tool_use` block isn't permission to run it. With the Claude API, run tool calls only when `stop_reason` is `tool_use`, and on a stream only after the `message_stop` event has arrived.

A stream helper's final message can end with a `tool_use` block whose input is incomplete. This matters on Claude Opus 5.6 and Claude Sonnet 5.6, where strict tools (`strict: true`) can end in `stop_reason: "schema_enforcement_failed"`, and calls in such a response must not run.

Don't rely on the number of calls either. Even a successful response can hold fewer tool calls than Claude made.